`gateway.replicaCount` gets attention twice when a Helm deployment of a Claude Enterprise MCP tunnel changes its certificate option. Before setup, pick a count for the second install that holds all installs to three tunnel clients (pods and hosts) or fewer, because a client can be refused above that. Next to one default install, which has two clients, the count is `1`. After the first install is removed, you may raise the count to the first install's value and apply the change.